Tidio, maker of the Lyro AI agent, treated safety and reliability as its main concerns when selecting an AI partner. CTO Marcin Gwizdała said, "Claude consistently follows instructions and adheres to prompts better than alternatives we tested." He added that Claude's built-in guardrails, together with Tidio's additional security layers, made the company confident that Lyro would not generate harmful or inappropriate responses to customers. These are his assessments from Tidio's own testing, quoted in Anthropic's customer story, which names no specific Claude version.